**I'm in private practice with several clients. Does the Product Legal plugin for Claude have a way to organize work by matter?**

Yes. The matter-workspace skill in the Product Legal plugin manages matter workspaces, and it is meant for working across multiple clients or matters in private practice. It supports five operations: new, list, switch, close and detach. You can create a workspace, list the ones you have, switch from one to another and close one. Detaching takes you to the practice level, as opposed to working within a particular matter.